**Work plan: dividing an Okta and Claude API federation rollout between two owners**

A rollout of Workload Identity Federation touches two admin surfaces, so a team can split it between an Okta owner and an Anthropic owner. The outcome is a workload that exchanges an Okta token for a short-lived Anthropic access token.

**Okta owner**

1. Confirm that API Access Management is enabled for the Okta organization. Federation with the Claude API depends on a custom authorization server, and those servers require this feature.
2. In the Okta Admin Console, create an **API Services** app integration (OIDC, machine-to-machine). Menu paths vary with org configuration and console version.
3. On the custom authorization server, set the audience to `https://api.anthropic.com` and make sure a scope such as `anthropic.access` exists.
4. Add an access policy with one or more rules allowing this app to request that scope.
5. Hand over the app's generated Client ID and the server's issuer URL.

**Anthropic owner**

1. Verify permission to create service accounts, federation issuers and federation rules in the Claude Console for the Anthropic organization.
2. Create one of each, through the Admin API or the Console wizard. The wizard is at `platform.claude.com/keys/workload-identity`, under **Connect workload** and then **Custom OIDC**.
3. Fill in the rule. Anthropic's example is named `okta-pipeline` and carries an `issuer_id` (`fdis_...`), a `match` block containing `subject_prefix` (the Client ID) and `audience`, a `target` of `{"type": "service_account", "service_account_id": "svac_..."}`, a `workspace_id` (`wrkspc_...`), `"oauth_scope": "workspace:developer"` and `"token_lifetime_seconds": 600`.